A request to AWS Bedrock (Amazon Bedrock), sent by the Bedrock client on an application's server, includes two things: the user message and a model ID. The user message is the text that the person submitted in the chat interface, for example "Define quantum computing". The model ID names the model that should handle the request, such as Claude Haiku or Claude Sonnet.